**Q: We grade on several metrics and have train, validation and test splits. How does a hillclimb report know which metric the per-split scores refer to?**

Set `summary.headline_metric` in the hillclimb v2 `state.json`. It holds the id of the metric that the split scores were computed over, and it also titles the score-by-split chart in `report.html`.

```ts
summary?: {
  headline_metric?: string,  // metric id
  test?:  SplitScore,
  val?:   SplitScore,
  train?: SplitScore,
}
```

The scores themselves go in `summary.test`, `summary.val` and `summary.train`, each a value of type `SplitScore`. The `test` score is the headline and is shown with confidence interval (CI) bars. All of these fields are optional, and the renderer hides any that you omit.